Claude Enterprise MCP tunnels offer three certificate options, and the rule is to take the first that fits. **Your own server certificate** applies when the certificate authority (CA) key must stay out of the deployment; you create a dedicated CA, and you issue and renew the certificate. **Your own CA** applies when the deployment can't have a setup token or access to `api.anthropic.com`; you create the CA, and its key is in the deployment. **Setup token** applies when neither of the others fits, and it also puts the CA key in the deployment.